**Why did Chatbase go with Claude over other models? Did they compare them at all?**

They did. Chatbase, the AI customer support platform, built a comparison tool that let its customers test different AI models side by side. According to Anthropic's case study, that tool revealed Claude's superior conversational abilities. Founder Yasser Elsaid described the difference this way: "Claude is more conversational and provides more details - it asks questions at the end, trying to see if the problem was solved." Of the alternatives, Elsaid said, "Other models are less warm, just straight to the point, not really conversing with the person." These are the founder's observations as the case study reports them, and it does not name the Claude version or the other models compared.